A request in Claude Code such as "make a shared task spreadsheet" can be filled from the Sheets artifact template, and that template depends on a connector whose name does not mention spreadsheets. It needs `claude.ai Claude Docs`. Claude Code lets you disable just that one connector, but anyone who relies on Sheets should keep it enabled, or turn it back on first if it was disabled.